**Shared user profile: two cautions**

A profile shared across a non-promptable offering's end customers (your own customers) comes with two cautions under Enterprise Frontier Safeguards (EFS) on Claude Platform. First, any restriction or ban applied to it affects every end customer it covers. Second, it is off limits to promptable offerings: don't send their traffic under it. That second rule has no exception for a single product that contains both a promptable and a non-promptable offering.